**Allowing or denying an agent's tool call**

When a tool call in a Claude Managed Agents session (beta) waits for your decision, the answer is one of two strings, `"allow"` or `"deny"`. The string goes in `result` (`Result` for C# and Go). You identify the call by its event ID, passed as `tool_use_id`; Java writes this as `toolUseId`, PHP as `toolUseID`, and both Go and C# as `ToolUseID`. The event that carries these fields is `user.tool_confirmation`. This Python snippet denies the call whose event ID is stored in `event_id`:

```python
client.beta.sessions.events.send(
    session.id,
    events=[
        {
            "type": "user.tool_confirmation",
            "tool_use_id": event_id,
            "result": "deny",
        },
    ],
)
```